Support agents at an interview-practice app want to tell a customer whether Anthropic has restricted that customer's user profile. A developer proposes looking in the log of incoming alerts and answering "no" when it's empty.

An empty log proves nothing here. Organization webhooks (beta on the Claude API) define two user profile events, `user_profile.enforcement_action_opened` and `user_profile.enforcement_action_resolved`, covering a restriction or ban and its end. An endpoint can list both in `enabled_events`, but delivery isn't live and Anthropic doesn't send them. The dependable answer comes from the catch-up check for this event group: list the organization's profiles by enforcement status. If the customer's profile is absent from those lists, it has no open enforcement action. The support tool should read from that listing, refreshed at a regular interval such as once a day.